A Go service that writes product descriptions for an online shop searches error text for the word "limit" to decide whether to try again. Hitting a rate limit and reaching the monthly spend cap both produce a 429 from the Claude API, and a spend-cap 429 keeps failing until access resumes. On the Messages API, the spend-cap response adds an error code, a value naming one specific cause. The Anthropic Go SDK exposes both the code and the HTTP status on `*anthropic.Error`:

```go
var apierr *anthropic.Error
if errors.As(err, &apierr) {
	if apierr.ErrorCode() == anthropic.ErrorCodeEnforcedSpendLimitReached {
		// spend cap reached
	} else if apierr.StatusCode == http.StatusTooManyRequests {
		// any other 429
	}
}
```

`ErrorCode()` tests one code, and each code has its own constant. `StatusCode` tests one HTTP status.